The README of Claude Quickstarts (the GitHub repository anthropics/claude-quickstarts, a set of starter projects for the Claude API) lists two places under its "Community and Support" heading. The first is the Anthropic Discord community at https://www.anthropic.com/discord, which users are invited to join for discussions and support. The second is the Anthropic support documentation at https://support.anthropic.com, recommended for additional help.